**Cloud project rights to rule out with the self-hosted Agent Proxy**

The self-hosted Agent Proxy (public beta) for Claude Code comes with a warning about cloud projects or accounts that host the proxy, a runner, or the orchestrator. Identities that sessions can use, such as the runners' identity or the proxy's cloud identity, must not be able to do the following there:

- create, change, or delete VMs, except that a runner may delete its own VM
- run commands on VMs
- deploy code
- read or copy disks, snapshots, or VM images